Readers of a comparable company analysis are meant to find, in its notes, the investment thesis, the most important metrics and how to read the statistics; how Enterprise Value was calculated, what growth rates were used and what was adjusted; key definitions; and the data's origin, period and verification. For accuracy and traceability, Model Context Protocol (MCP) sources from S&P Kensho, FactSet and Daloopa take priority if available. These four components (analysis framework, valuation methodology, key definitions, and data sources and quality) are required by the comps-analysis skill in Anthropic's financial-services GitHub repository, market-researcher plugin.